**Rate limits for Claude Fable 5, 5.1 and 5.2**

Rate limits are grouped unevenly across these three models. Claude Fable 5 and Claude Fable 5.1 share a single limit, and Claude Fable 5.2 has one of its own. The following Python change therefore moves requests onto a different limit, so check your rate limits before production traffic follows it:

```python
model = "claude-fable-5-1"  # Before
model = "claude-fable-5-2"  # After
```